How many old snapshots you need to read decides which call to make against a Claude Managed Agents memory store (public beta). For the text of one memory version, an immutable record of a past change, fetch it by ID in the Python SDK and read `version.content`:

```python
version = client.beta.memory_stores.memory_versions.retrieve(version_id, memory_store_id=store.id)
print(version.content)
```

For the text of many versions at once, use the listing, but remember that `memory_versions.list` returns metadata only unless you pass `view="full"`.